`POST /v1/deployments` is the CreateDeployment endpoint of Claude Managed Agents (beta). It creates a scheduled deployment, meaning a resource that runs an agent on a recurring cron schedule and creates a session at each firing. A later change to that deployment's configuration goes through UpdateDeployment, which is also a `POST` but includes the deployment's ID in the path:

```
POST /v1/deployments
POST /v1/deployments/{deployment_id}
anthropic-beta: managed-agents-2026-04-01
```